A cryptography researcher keeps her lemma in a file whose name contains a space, while her colleague prefers typing problems over several lines. Both want to know how Claude Code will tell a filename from a problem.

The `/math-proof:siege` skill of the math-proof plugin first removes any leading settings. If what remains is a single line that, taken whole, is the path of an existing file, that file is the problem file. Surrounding whitespace and one pair of enclosing quotation marks are removed, and backslash-escaped spaces are read as spaces, so her quoted path works. The skill tells Claude to check existence with the Read or Glob tool, not the shell. When the text is neither an existing file nor something that can only be a file path, everything remaining is the problem statement, taken verbatim with its line breaks, as in her colleague's case.